An approval limited to `org:billing_attribution`, the deprecated scope in Claude Platform Linked billing (beta), lets an OAuth app bill that customer's Claude organization only as the app's operator service account. Two events end this billing. One is the end of the customer's connection, the link between the customer and the app. The other is turning off operator-only authentication for the app, after which only customers' own access tokens can bill, and this customer has none.